**`validity_until` and expired prices**

`validity_until` is the date until which a supplier's bid is valid, in the supplier-bid contract of Anthropic's claude-for-manufacturing plugin. The two consuming skills test it against different dates. In the `supplier-quote-request` comparison, a date before today gets the bid flagged expired; it is shown but not recommended until restated. In `quote-build`, a date before the quote's date gets the price flagged as expired on the internal sheet.

```yaml
validity_until: 2026-12-21
```